A cloud admin at a real estate listings company is adding the firm's Google Cloud project to an application that a vendor requested. The vendor supplies its Claude-based code reviewer. A question appears about who the account serves, and he doesn't know, since another team runs the project. He is tempted to pick one and move on.

Asking that team first is the better move. When a cloud account is linked in an Enterprise Frontier Safeguards (EFS) application, Anthropic's Verification Portal can ask whether it's for internal use or customer use, and changing that answer afterward can take a support request. The setup guide defines both terms.

EFS is in beta and is for an organization's internal use only, unless Anthropic approves the company to offer it to customers. Through the vendor, approval covers only internal use, which the application asks the company to confirm.